Before launching a tool that sorts tenant maintenance requests by urgency, a property-software developer needs sample messages to try his prompt on. He has typed six by hand, covering a leaking tap, a broken heater and similar complaints, and they all sound like him. Writing dozens more would take the afternoon.

The Developer Console can do this writing for him. Since July 9, 2024, it has been able to generate test cases for prompts automatically, using Claude. A test case here is an example input to run the prompt against. He brings his sorting prompt to the Developer Console and has Claude generate the test cases there, in place of inventing each tenant message himself. His time then goes to checking whether the prompt assigns sensible urgency levels.